**Q: Claude Desktop updated to v6.6395.1 a day after v6.6395.0. Did the bundled Claude Code change? I look after our SSH hosts.**

No. Claude Desktop v6.6395.0, released on 2026-11-17, and v6.6395.1, released on 2026-11-18, both bundled Claude Code 2.1.326. For administrators of SSH hosts, the two releases also listed the same SSH helper version, 13047a5194346a68538f5525406bf5f861013d73, and the same SSH host launcher contracts: contract 1 for sessions and contract 2 for plugin commands.

The v6.6395.1 release notes reported no user-facing changes in any area: General, Code, Cowork or third-party (3P) deployments. The user-facing changes in this pair of releases all arrived with v6.6395.0.